**Two sets of administrator settings affect Cowork**

Cowork (local mode) in Claude Desktop is shaped by two separate sets of administrator settings. One set is Claude Code's managed settings, which reach Cowork tasks as well as Claude Code in the terminal. For example, `cleanupPeriodDays`, which controls how long a computer keeps Cowork tasks, belongs there. The other set holds keys such as `isDesktopExtensionEnabled` and `otlpContentCapture` and is installed on each computer by a device management tool. That second set is the Claude Desktop policy.